**Putting text at the very top of a file**

A module docstring added to `primes.py` goes ahead of the existing first line. Claude's insertion position counts as "after line N", and the number 0 is the value for the beginning of the file. The field carrying this number is `insert_line`, used with the `insert` command of `str_replace_based_edit_tool`, the text editor tool in the Claude Messages API.

```json
{
  "type": "tool_use",
  "id": "toolu_01A09q90qw90lq917835lq9",
  "name": "str_replace_based_edit_tool",
  "input": {
    "command": "insert",
    "path": "primes.py",
    "insert_line": 0,
    "insert_text": "\"\"\"Prime number utilities.\"\"\"\n"
  }
}
```